**Q: Before we flip off "Allow access to the MCP connector", what exactly breaks? We run direct API calls, batches and Claude Managed Agents.**

All three are affected wherever they rely on Model Context Protocol (MCP) servers:

- **Messages API:** a request containing `mcp_servers` fails, and the error code is `organization_mcp_servers_disabled`.
- **Message batches:** every request in the batch that contains `mcp_servers` receives an `errored` result.
- **Claude Managed Agents:** sessions can't use MCP servers.

An organization admin controls the setting on the Capabilities page of the Claude Console, and the change can take up to an hour to apply. It is offered only on the Claude API, Claude Platform on AWS, and Claude Models on Google Cloud (Anthropic managed). MCP clients that you run yourself are unaffected.